# Decision guide: how each SDK language shapes a tool-runner tool

The tool runner is the beta SDK helper that handles the agentic loop for Claude: it runs requested tools and sends back the results. Teams picking a language for a tool-using service will find that Java, PHP, Ruby and Rust differ in where the JSON schema comes from, and in whether a runner exists.

**Java suits schemas derived from classes.** You write an input class, put Jackson's `@JsonClassDescription` on it for the tool description, and put `@JsonPropertyDescription` on every public field for parameter descriptions. `BetaRunnableTool.of(GetWeather.class, input -> ...)` then attaches a lambda, which reads fields such as `input.location` and `input.unit`.

**PHP has you write the schema directly.** The constructor of `Anthropic\Lib\Tools\BetaRunnableTool` takes the definition as an array next to the closure:

```php
new BetaRunnableTool(
    definition: ['name' => ..., 'description' => ..., 'input_schema' => [...]],
    run: fn (array $input): string => ...,
);
```

**Ruby uses declarations.** A tool inherits from `Anthropic::BaseTool`, states its description with `doc "..."`, names its parameter class with `input_schema`, and implements `def call(input)`. The parameter class inherits from `Anthropic::BaseModel` and has lines such as `required :location, String, doc: "..."` and `optional :unit, Anthropic::InputSchema::EnumOf["celsius", "fahrenheit"], doc: "..."`. The SDK turns this into JSON schema automatically.

**Rust requires the manual loop.** Its SDK ships without a tool runner, so a Rust application handles tool calls, tool results and conversation management in its own code.